Sofia is planning a hardware startup's companion app and asks a mentor what is most likely to wreck her dates. She expects to hear about bugs. Her plan, meanwhile, never mentions that two features are waiting on a vendor and on the platform team.

The roadmap-update skill in Anthropic's product-management plugin says: "Dependencies are the biggest risk to roadmaps. Surface them explicitly." A dependency is something an item needs before it can proceed, and the skill sorts them into technical, team, external, knowledge and sequential types. Sofia's vendor is an external dependency, and the platform team's work is a team dependency.

The skill tells Claude to bring these into the open. Its advice for managing them is to list each one in the roadmap, assign an owner, set a "need by" date, build buffer and have a contingency plan for a slip.